**When a Claude client needs no HTTP edits for SDK 1.x**

A float for the timeout and an integer for the retry count, such as `timeout=30.0` and `max_retries=3`, carry over from the 0.x `anthropic` Python SDK to 1.x untouched. Conversion work appears only where an `httpx` object is handed to the SDK or received from it. The scope is that narrow because the library 1.x uses for its HTTP layer offers the same classes and the same behaviour as `httpx`. That library is `httpx2`, the maintained, API-compatible fork.